**Q: Incident in progress: the agent identity signing key for self-hosted Claude Managed Agents is exposed. Should I keep it published until its tokens run out, like in a normal rotation?**

No. That grace period belongs to planned changes. For a leak, act right away on the server side:

1. Publish a key set that holds only a new key.
2. Clear your web host's cache.
3. Restart every server with the new key.

Make sure the leaked key isn't in `published_key_files`. Then check the logs of each server: every one should report the new key's ID as `signing_key_id`. The MCP servers and gateways that check your tokens accept the leaked key until they get the new set, so contact their owners now as well.